The cleanup rule in an orchard cooperative's harvest-report library assumes that a file disappears only when its conversation does. Then a yield table generated by a tool in a Claude chat returns 404, while the chat shows no sign of deletion, and the rule has no branch for it.

That assumption is too narrow for the Claude Compliance API. Generated files are usually deleted with their chat, but one might also have been deleted on its own. The check uses Get chat messages: when the chat isn't deleted, compare the `claude_gen_file_...` ID with the `generated_files` array on the chat's messages. If the file is no longer listed there, it might have been removed separately from the chat. The absence is a possible explanation rather than proof, so the library's status label should say "possibly deleted individually".